**Predicting which copy of a memory survives**

Look at what happened on the store's side first. If the store has a changed version, that version ends up in the sandbox, and it makes no difference whether the agent edited or deleted its file. If the memory was deleted from the store while the agent edited its file, the file prevails and the memory is recreated. The worker of a Claude Managed Agents self-hosted sandbox (beta) applies these outcomes at its next sync, as its conflict resolution for stores attached with `access: "read_write"`.